The build script for the Claude Office add-in warns about any `access_policies` statement that has a label-name rule and no GUID rule. The fix is to put `mip_label_guid` beside the name in the same resource, with every sublabel's GUID in the case of a parent group. Without it, a name-only `deny` can let a file pass and a name-only `allow` can fail to admit one. The cause appears after a tenant enables co-authoring for files with sensitivity labels: Office may then keep the label, as a GUID with no name, only in `docMetadata/LabelInfo.xml`.